**Decision guide: will Skills over MCP work in my Claude Code setup?**

Skills over MCP, a beta announced on November 24, 2026, allows an MCP server to provide skills in addition to tools. These questions cover several of the conditions that decide whether it works.

**Which version of Claude Code is installed?** The beta requires v2.1.331 or later. The feature is also in beta in Claude itself.

**Where is Claude Code running?** The terminal and the Desktop app's Code tab are supported. The VS Code extension was still receiving the feature as a rollout at the time of the announcement. During the beta, three routes are excluded: Claude Code used through cloud platforms, claude.ai/code, and the SDKs.

**Which model is selected?** Skills over MCP doesn't work with Claude Opus 4.7, Claude Sonnet 4.6, or older models.

**Is it a HIPAA session?** The feature doesn't work in HIPAA sessions.

**Which plan is the account on?** On Pro, Max, or Ultra, Skills over MCP is on by default. For a Team or Enterprise member who signs in with /login, it is off until an Owner turns it on, so the next step is to ask that admin.

A Max subscriber running Claude Code v2.1.331 in the terminal, for example, meets the version, location, and plan conditions. If that user has Claude Sonnet 4.6 selected, Skills over MCP still won't work.